A tech lead has opened a login link and is looking at an approval screen with several checkboxes. He isn't sure which ones an unattended bug-fixing agent should get.

For the vault credential in the sentry-autofix quickstart (anthropics/claude-quickstarts), he leaves only **Inspect Issues & Events** and **Seer** checked on Sentry's approval screen. The vault credential is the one stored with Anthropic for Claude Managed Agents sessions that a webhook starts, and it is separate from the Claude Code plugin's sign-in. The helper that printed the link, `npm run sentry-login`, requests three of the five scopes the server offers: `org:read`, `project:write`, and `event:write`. It refuses to store a token that reports a scope outside those three, so a broader token never reaches the vault.